A QA engineer keeps his own sandbox URLs and favorite test data in a note he doesn't want in the team's repository. He also checks out several branches at once in separate git worktrees, and his note appears in only one of them.

For private per-project preferences, Claude Code uses a `CLAUDE.local.md` file at the project root, which he should add to `.gitignore` so it isn't committed. Because it is gitignored, it exists only in the worktree where it was created. To share personal instructions across worktrees, he imports a file from his home directory instead:

```text
# Individual Preferences
- @~/.claude/my-project-instructions.md
```

In a project-level memory file, this import resolves outside the working directory, so Claude Code asks for approval the first time he starts an interactive terminal session in the project.